**Q: I called `PushMessages()` inside my C# tool runner loop to add a note, and now my tool never executes. What happened?**

Your call took over that turn. The tool runner, a beta helper in Anthropic's C# SDK for the Claude API, normally runs the tools Claude asks for and appends the assistant message and tool results to the history. Calling `PushMessages()` or `SetParams()` in the loop body flags the runner's state as modified. For that turn the runner then skips its automatic append and leaves the tool calls unexecuted.

The fix is to supply what the runner would have added. Run the tool in your own code, then push the assistant message and a tool result along with your note. If you leave those two out, the conversation makes no forward progress.